The variables `ANTHROPIC_BASE_URL` and `ANTHROPIC_API_KEY` (or `ANTHROPIC_AUTH_TOKEN`) route a self-hosted Claude Managed Agents server through a model gateway while it stays on the default provider. The first holds the gateway's address and the second holds the credential that the gateway expects. This works for a gateway that takes the same requests as the Claude API with one long-lived credential. With the token, remove the API key, or the key is sent instead. On Docker Compose, set the variables in `.env`. Shell values override that file, so prefix each `docker compose` command:

```bash
env -u ANTHROPIC_BASE_URL -u ANTHROPIC_API_KEY -u ANTHROPIC_AUTH_TOKEN docker compose up -d
```